A factory-maintenance tool runs in a private Kubernetes cluster whose identity service cannot be reached from the public internet. Its developer wants the pods to call the Claude API with cluster-signed tokens, but Anthropic has nowhere to download the cluster's public keys.

Workload Identity Federation handles this through the JWKS source on the federation issuer, the resource that registers an identity provider. The JWKS is the set of public keys Anthropic uses to verify JWT signatures. There are three modes:

- `discovery`, the default, suits any provider that serves `/.well-known/openid-configuration` at its issuer URL.
- `explicit_url` points directly at a JWKS endpoint.
- `inline` uploads the key set itself, for issuers not reachable from the public internet.

The factory's cluster calls for `inline`: the developer uploads the cluster's key set when configuring the issuer.